The 2026 State of AI Agents Report includes a survey conducted with Material. In it, 96% of respondents felt optimistic about the business impact of AI agents at their company. The report describes this as similar sentiment to what Anthropic's 2025 Economic Index showed, namely that businesses were deploying AI where model capabilities were strong and automation created real economic value.